**Retirement of an MCP Working Group**

Working Group retirement in Model Context Protocol (MCP) governance is defined by SEP-1302, a Final proposal created on 2025-08-05 and kept as a historical record. A Working Group is retired in any of these cases:

- Community moderators or core+ maintainers decide that it is not meeting expectations.
- It has had no work-in-progress Issue or PR for at least a month.
- It has completed all the Issues and PRs that it intends to pursue.